The build pipeline of an astronomy club's observation planner turns red. A static type checker objects to one line in the Python code that defines the agent's tools, the line asking the server to evaluate each call. The developer suspects the value itself is wrong.

The value is fine. Python, TypeScript and Ruby code passes the Claude Managed Agents `auto` permission policy in the same shape as the JSON, as a plain dict, object literal or hash. In Python:

```python
tools = [{
    "type": "agent_toolset_20260401",
    "default_config": {"permission_policy": {"type": "auto"}},
    "configs": [
        {"name": "web_fetch", "enabled": False},
        {"name": "web_search", "enabled": False},
    ],
}]
```

The Python and TypeScript SDKs type-check `{"type": "auto"}` only from the release that adds it, so an older release can flag the line. The wire API accepts the value either way. Moving to an SDK release that includes the type resolves the checker's complaint.